**Which TypeScript call matches Python's `until_done()`?**

Python developers get the last message of a Claude tool loop from `runner.until_done()`. The Anthropic TypeScript SDK reaches the same result with a keyword: you apply `await` to the beta tool runner itself. Use this when the intermediate messages don't matter to the program. With tools `getWeatherTool` and `calculateSumTool` already defined, the code below runs the loop on `claude-opus-5-6` and logs the text blocks.

```typescript
const client = new Anthropic();
const runner = client.beta.messages.toolRunner({
  model: "claude-opus-5-6",
  max_tokens: 1024,
  tools: [getWeatherTool, calculateSumTool],
  messages: [{ role: "user", content: "Is it sunny in Paris? Also, what's 15 + 27?" }]
});

const finalMessage = await runner;
for (const block of finalMessage.content) {
  if (block.type === "text") {
    console.log(block.text);
  }
}
```